**Q: I'm new to this. Our company keeps its data in Snowflake, and I'd like Claude to be able to reach it. Is there something for that?**

Yes. The Claude marketplace on claude.com has an entry named "Snowflake," which is the Snowflake MCP server, and its page offers an "Add to Claude" link. According to that listing, the server can be used to "securely and easily retrieve" data from your Snowflake account. Two kinds of data are covered, structured and unstructured, so the server is not limited to one or the other. The words "securely" and "easily" are the listing's own description of how the retrieval works.